**`memory_store`: the one resource type for self-hosted environments**

`memory_store` is the resource type that attaches an Anthropic-hosted memory store to a Claude Managed Agents (beta) session, and it is the only resource type that `self_hosted` environments accept. Supplying a `file` or `github_repository` resource for such an environment fails with a 400 error whose message reads: "Environment env_... is a self-hosted environment. `resources` are not supported with self-hosted environments."